**Choosing where to launch a load test against an MCP server**

If a load test should connect to the server, run and then disconnect, the MCP Inspector CLI does that with `--method tools/call --load`. When a connection is already open and the run should use it, mcpdo accepts `tools/call --load` and carries out the run inside its daemon. For a run started by hand from the Inspector's web client, go to the Tools screen, where a tool offers the **Load test** button.